A support lead at a software company uses a small terminal tool to flip through the people in a Workspace. Whenever he overshoots the person he wants, the tool forces him to restart from the top. He asks its maintainer for a key that steps back one page.

The maintainer finds what she needs in the Claude API's List Workspace Members response. The `first_id` field is the first ID in the `data` list, and it can be passed as the `before_id` query parameter to fetch the previous page.

```bash
curl "https://api.anthropic.com/v1/organizations/workspaces/$WORKSPACE_ID/members?before_id=$FIRST_ID" \
    -H 'anthropic-version: 2026-10-21' \
    -H "Authorization: Bearer $ANTHROPIC_API_KEY"
```

The tool saves `first_id` from each response as `$FIRST_ID` and sends it when the back key is pressed. Since `first_id` is a string or null, the tool handles the null case before sending.